A retired schoolteacher gets a text saying a parcel is being held and that she should follow a link to arrange delivery. She is expecting a package, but the web address looks odd, and she wants a second opinion before touching it.

The Malwarebytes plugin in the Claude marketplace is built for this kind of check. Its tagline reads "Check links, phones, and emails for scams." With it, a user can verify links, emails, phone numbers and domains against Malwarebytes threat intelligence directly from Claude. She could check the link itself, the number the text came from, and the domain in the address. The plugin's marketplace listing has an "Add to Claude" button, and its tools include `reputation-check_link` and `reputation-check_phone`.